**The token counting endpoint and the `compaction` parameter**

The Claude token counting endpoint ignores the `compaction` parameter, which on the Messages API requests an on-demand conversation summary (beta header `compact-2026-09-04`). There is one exception, involving async tools, whose `tool_result` blocks can have `status: "running"`. A token counting request that sets `compaction` gets a 400 error when its `messages` contain a block with that status. The parameter in question looks like this:

```json
{
  "compaction": {"type": "summarize"}
}
```